**Q: I'd like to chain five or six backup models in `fallbacks` on the Claude API, maybe repeating my favorite so it gets a second try. Allowed?**

Neither part will work. In server-side fallback (beta), which retries a safety-classifier refusal on another model, a `fallbacks` list takes 1 to 3 entries, and a count outside that range returns a 400 error. The entries run in the order you list them, each gets exactly one attempt, and then the next entry runs.

Repeats are out as well. Every entry has to differ from the other entries and from the model you requested. The comparison happens after aliases resolve, so an alias pointing to the same model counts as a duplicate. Each entry must also be among the requested model's permitted fallback models.